On Monday morning, several clerks at Irina Petrova's shipping office opened Claude Desktop and met a login prompt they could not complete. Her settings server had no login flow, and it rejected requests as unauthorized whenever a backend hiccuped.

Her deployment uses Claude Desktop's request-headers bootstrap mode, where configured headers authenticate the fetch from the configuration server. On a `401` or `403`, the app discards the cached output of `bootstrapHeadersHelper`, the executable that prints the headers, so the next fetch (a background check or a relaunch) runs it again.

Timing decides the rest. During a background check, the app keeps the running configuration and retries at the next check without prompting. At launch, it also shows a sign-in prompt, which succeeds only if the server implements the device-code grant. Irina's headers-only server should send `401` or `403` only for a genuinely unusable credential.